`useSession`, the hook that manages a Zoom video session's lifecycle in `@zoom/videosdk-react`, returns four fields. Three are booleans: `isInSession` is true while the user is currently in the session, `isLoading` is true while the session join is in progress, and `isError` is true when an error occurred. The fourth field, `error`, holds an Error object if there is one.

```tsx
const { isInSession, isLoading, isError, error } = useSession(topic, token, userName);
```